**Foundry is Foundry, isn't it? Our app compacts with Claude Opus 4.7 on the Anthropic-hosted side, and ops wants to move it to Azure hosting.**

Hosting changes the model list, and Claude Opus 4.7 isn't on the Azure one. Keep-tail compaction (summarizing older turns, then sending recent turns verbatim after the summary) is a Messages API beta under `compact-2026-09-04` on both kinds of Microsoft Foundry. Hosted on Azure, it supports seven models: Claude Opus 5.5, Claude Opus 5, Claude Opus 4.8, Claude Sonnet 5.6, Claude Sonnet 5.5, Claude Sonnet 5 and Claude Haiku 5.5. Hosted on Anthropic, it supports seventeen, adding the Fable 5.2, 5.1 and 5 models, Mythos 5.2, 5.1 and 5, Opus 5.6, 4.7 and 4.6, and Sonnet 4.6. Choose one of the seven before you migrate.